**When setting up a Zoom Rivet server, I pick one auth method for the whole app, correct?**

Not quite: the choice is made per module. In the lifecycle pattern that the `rivet-sdk` skill of the partner-built Zoom plugin for Claude gives for Zoom Rivet, step one is to choose your modules and an auth model for each of them. The options it lists are Client Credentials, User OAuth, S2S OAuth and Video SDK JWT. Step two is to instantiate the client or clients, supplying credentials, a webhook secret and a per-module port. The port, like the auth model, is therefore set module by module.